`plugin-mcp-auth/` and `connectors/*/plugin-mcp/` are locations in the application-data directory of Claude Desktop on third-party (3P). On Windows and Linux, they hold the `.credentials.json` file, which stores the user's sign-ins to plugin servers that were made outside **Code**. The app does not encrypt plugin server sign-ins on those two platforms.